**`--health-host` for the self-hosted runner orchestrator**

`--health-host 127.0.0.1` is an option that Claude Code 2.1.334 (December 1, 2026) added to the self-hosted runner's orchestrator, for its health and metrics pages.

```
--health-host 127.0.0.1
```

Two related additions landed in Claude Code on the web. In your sessions on self-hosted environments, `/status` began listing the environment and machine names and IDs, with a copy button for each ID. A self-hosted environment's admin details also began warning when some runners are too old for a model, naming the model and the minimum Claude Code version.